Every time Claude Code wanted to run the same harmless tool, it stopped to ask Jonas, a backend developer, for approval. Meanwhile there were other actions he wanted blocked outright. He needed to decide which tools run freely, which need a prompt, and which are refused.

The `/permissions` command in Claude Code manages exactly those three kinds of rules for tool permissions: allow, ask, and deny. It opens an interactive dialog where Jonas can view the rules by scope, add new ones, remove old ones, and manage working directories. The alias `/allowed-tools` does the same thing.

```
/permissions
```

His teammate works in the Claude Code desktop app, where the route differs. In the desktop app, you change these rules by editing your settings files instead of using this dialog.